**The `{session_id}` path under `/v1/compliance/apps/sessions/local`**

`GET /v1/compliance/apps/sessions/local/{session_id}` reads the metadata of a single local session, meaning a conversation with Claude that ran on a user's machine. It is part of the Compliance API for Claude Enterprise organizations and needs a Compliance Access Key with the `read:compliance_user_data` scope. The body is the session object itself, identical in shape to an entry in the list response. No envelope wraps it, and it carries no transcript content. An ID that is malformed produces 400 Bad Request.

```bash
curl --fail-with-body -sS \
  "https://api.anthropic.com/v1/compliance/apps/sessions/local/clls_01HxKpLmNoPqRsTuVwXyZaBc" \
  -H "x-api-key: $ANTHROPIC_COMPLIANCE_ACCESS_KEY" \
  -H "anthropic-version: 2026-10-21"
```